`event_deltas[]` has per-connection scope in Claude Managed Agents (beta), not per-session scope. The query parameter asks for live previews on the stream request that carries it, and other connections to the same session are unaffected. In the Python SDK, the opt-in is an argument of each stream call:

```python
with client.beta.sessions.events.stream(
    session.id, event_deltas=["agent.message"]
) as stream:
    for event in stream:
        print(event.type)
```

A connection opened without it shows buffered events and no `event_start` or `event_delta`.